Removing a group-to-seat-tier mapping in Claude for Government does not by itself take the tier away from the group's members. They keep the seat tier, along with its models and spend limits, until another mapping or an owner moves them. The same holds for someone who leaves a mapped directory group. On a tier with a seat limit there is one more way to be moved: a reconciliation, the pass that applies directory pushes and mappings to the user list, can move them too.